Deshawn hosts a small podcast and has built a tool that helps listeners outline their own episodes. Before mentioning it on air, he wants to know who gets the bill if thousands of people start using it.

He built it as a Claude-powered artifact, an app made in the Claude app that interacts with Claude through an API. Under the arrangement Anthropic announced on July 25, 2025, each person who uses such an app authenticates with their existing Claude account, and their API usage counts against their own subscription rather than the creator's. Anthropic puts it directly: "You pay nothing for their usage."

So Deshawn can share the link widely. Each listener's use draws on that listener's Claude subscription, and he pays nothing for it.